**Reading and changing Google-managed data controls in the Claude API: a comparison**

The beta User Profiles part of the Claude API has a Providers group with two endpoints for Google-managed data controls. Both concern the encryption keys and storage buckets that a user profile has for Claude on Google Cloud's Agent Platform. They share one path, in which `{user_profile_id}` identifies the profile, and the HTTP method decides which operation runs.

| | Get Google-Managed Data Controls | Update Google-Managed Data Controls |
|---|---|---|
| Method | `GET` | `POST` |
| Path | `/v1/user_profiles/{user_profile_id}/providers/google/data_controls` | `/v1/user_profiles/{user_profile_id}/providers/google/data_controls` |
| Purpose | Reads the profile's encryption keys and storage buckets | Turns a control on or off, or changes the key or bucket set for a region |
| Regions | Reports each region's status | Keeps omitted regions as they are |

Get Google-Managed Data Controls is the reading operation. Its response holds the profile's encryption keys and storage buckets for Claude on Google Cloud's Agent Platform, and it gives the status of each region alongside them.

Update Google-Managed Data Controls is the writing operation, and it offers two kinds of change. One switches a control on or off. The other replaces the key or bucket that is set for a region. The update is partial: a control that the request does not mention keeps its current setting, and the same holds for a region that the request does not mention. A `POST` therefore does not need to restate the settings that should remain in place.